**Q: I'd like to know how much our researchers picked up the Claude Science desktop app. Is there reporting for that, and would it show me what they typed?**

Usage analytics provide that reporting. They show your organization adoption and session metrics for Claude Science, and they contain no conversation content, so members' prompts and Claude's replies don't appear in them.

Session transcripts come from a different feature. On Enterprise plans with the Compliance API enabled, an organization gets read-only transcripts of members' Claude Science sessions, and that coverage is in beta.

The standalone app has since closed. Access ended on December 16, 2026, and on January 8, 2027 for Enterprise.